**A teammate's cleanup script uses a different API key from mine. It can't touch the custom Skills I uploaded to the Claude API, right?**

It can, if that key has access to the same workspace. Custom Agent Skills, meaning the bundles of instructions and scripts that you upload yourself, are accessible to the whole workspace. Any API key with access to that workspace can read, use and delete every custom Skill uploaded there, including yours.

The scope doesn't narrow in other directions either. A custom Skill isn't tied to an end user, a conversation or a session. If some Skills must be out of reach of your teammate's script, keep them in their own workspace and access them only with keys scoped to that workspace.